A marketing manager at a small online retailer has a year of campaign data and no analyst on the team. She needs to understand what the data contains, pull the right numbers out of it, and show her director some charts, and she would rather not assemble a separate tool for each step.

The Data plugin, listed in the Claude plugin marketplace at claude.com/marketplace/plugins/data, covers that whole sequence. Its listing says that it "transforms Claude into a data analyst collaborator." With the plugin, Claude explores datasets, writes optimized SQL for any dialect, builds publication-quality visualizations and creates interactive dashboards. All four abilities come in one plugin. She can get it through the "Add to Claude" button on the listing page.